A queue worker at Nneka's insurance-software company makes several Claude calls for each incoming message. Her monitoring backend lists the calls, but she matches them to messages by comparing timestamps by hand.

OpenTelemetry tracing for Claude removes that chore when she adds one span of her own per unit of work. A span is one timed step, and spans nest into a trace. Nneka opens a span when the worker picks up a message and calls the Claude SDK inside it. The SDK's spans land under hers. The SDK also sends a `traceparent` header, so the Claude API's spans, delivered to a telemetry destination registered in the Console, attach under the SDK's. Everything then sits beneath the operation that caused it.

Request handlers and cron runs get the same treatment. SDK and API spans are in beta, and API spans are available on the Claude API only.